**Q: Product manager here. Our summarization feature takes too long to finish writing long reports. What does Claude offer, and what's the catch?**

Look at fast mode. On supported models, such as Claude Opus 5.5, it raises output tokens per second (OTPS, the rate at which the reply is written) by as much as 2.5x over standard speed. Long reports are the kind of work where generation rate matters.

There are two catches. Fast mode is billed at premium pricing, so you are trading money for speed. It also doesn't target time to first token (TTFT), the delay before the reply begins. If your users complain about the total writing time, it fits. If they complain about the initial pause, fast mode isn't aimed at that. In the Messages API you opt in by setting `speed: "fast"` on the request.